A runbook at a regional bus operator ends with a vague step: "remove the test conversation from claude.ai." The on-call developer wants the exact command written down.

For a Claude Enterprise organization, the Compliance API's Delete chat call does it:

```bash
curl --fail-with-body -sS -X DELETE \
  "https://api.anthropic.com/v1/compliance/apps/chats/$CHAT_ID" \
  -H "x-api-key: $ANTHROPIC_COMPLIANCE_ACCESS_KEY" \
  -H "anthropic-version: 2026-10-21"
```

`CHAT_ID` holds the chat's ID, such as `claude_chat_01H5CWunD7RpVJ5bHa8RCkja`. The delete endpoints for files, project documents and projects follow the same pattern; only the URL changes.

The runbook should carry three warnings above the command. It permanently deletes the chat, all of its messages and any attached files, and cannot be undone. The Compliance Access Key must have `delete:compliance_user_data`, which is granted separately from the read scope. And nobody should run it without explicit authorization.